**Q: How do I hook my own automation into the browser use or computer use class in Anthropic's SDKs?**

There are two steps. First, create a subclass of the class you need, either the one for the browser use tool or the one for the computer use tool, in Anthropic's Python or TypeScript SDK. Second, add one method per tool. Those methods drive your own browser automation or desktop automation, so the automation being controlled is yours, and the methods are where you connect it. Anthropic described this pattern in the Claude changelog on October 7, 2026, when it announced both classes in beta.